**How to Set Up Linked Billing for a Claude Partner Product**

Linked billing is a beta feature that lets you pay for Claude usage in a partner's product from your own Claude Platform organization, with no API key shared. It is separate from Claude Marketplace purchases and is available only in products that support it.

**Check first**

- Anthropic must bill your Claude Platform organization directly. Organizations billed through a cloud provider cannot link, and neither can Claude subscription plans (Pro, Max, Ultra, Team, and Enterprise).
- Requests run in the partner's organization. Your data retention settings, including zero data retention, therefore do not apply to them.
- Anthropic says not to link if you need HIPAA, FERPA, or customer-managed encryption key (CMEK) coverage for this usage.
- The person approving needs the Admin or Billing role.

**Steps**

1. Open the partner's product and choose to link your Claude organization.
2. Sign in to Claude.
3. Set a monthly spend limit if you want one. This step is optional.
4. Approve the link. One approval by an Admin or Billing member covers the organization.

**Afterward**

The link is managed in the Claude Console, on the Linked platforms page. Go there to change the spend limit or to unlink the product, which you can do at any time.